Devon is the Microsoft Entra Global Administrator at a small accounting practice, and he already has a Claude account. Colleagues want Claude to search their work email, and he would rather not run API requests to authorize it. He can approve the Microsoft 365 connector for the whole tenant while connecting it himself.

In Claude, Devon finds Microsoft 365 and clicks "Connect," chooses "Work or school account" if asked, and authenticates with his Microsoft 365 credentials. When the requested permissions appear, he reviews them, checks the box that grants access on behalf of the whole organization, and accepts.

From then on, other people in the same Entra tenant follow the standard connection steps. They never see the consent prompt; they authenticate and start using the integration. On Team and Enterprise plans, a Claude organization owner also has to enable the connector.